A startup founder, Olu, runs an overnight Python agent that cleans up a codebase. He can tolerate about five dollars per run and currently sets an alarm to kill the process by hand.

The Python Agent SDK offers `max_budget_usd` in `ClaudeAgentOptions`, a `float | None` that defaults to `None`. The query stops when the client-side cost estimate reaches that value in US dollars. Because the estimate can pass the value, Olu leaves headroom and sets it below his real ceiling:

```python
from claude_agent_sdk import ClaudeAgentOptions

options = ClaudeAgentOptions(max_budget_usd=4.0)
```

The limit counts only the call's own spend. If Olu resumes last night's session with the `resume` option, the totals restored from that session don't count toward the four dollars, so the setting doesn't cap spending across several resumed calls.